**Were we ever authenticating with our `credentials` object?**

*Our TypeScript service has always built its Claude client with both `apiKey` and `credentials`. I assumed `credentials` won, or acted as a fallback. I'd like to know before we upgrade `@anthropic-ai/sdk`.*

It did neither. In v0, that combination sent the API key and ignored `credentials`. Version 1, the first release to use Claude API version `2026-10-21`, refuses the pair and throws a `TypeError`:

```typescript
// v0: API key sent, `credentials` ignored. v1: TypeError
const client = new Anthropic({ apiKey, credentials });
```

If the credentials object is what you meant to use, pass it alone:

```typescript
const client = new Anthropic({ credentials });
```

That edit changes which credential your requests carry, since they were using the key until now.